**Q: One of our Claude Tag Bundle credentials comes back with `"read_only": true`. My script edits the other credentials over the API. How is this one supposed to be edited?**

Change it in claude.ai. A Bundle credential is a secret that a Claude Tag Bundle holds for an outside service, and when its `read_only` field is true, claude.ai is where it gets changed, rather than the Claude API's beta Update Bundle Credential endpoint (`POST /v1/organizations/claude_tag/bundles/{bundle_id}/credentials/{credential_id}`).

A script that updates many credentials can check `read_only` on each `BetaClaudeTagBundleCredential` object first, skip those where it is true, and send updates only for the ones where it is false.